**Export and import between computers** is a Claude for Government setting that lets members move their Claude Desktop data to a new computer. A member exports a zip file on the old machine and imports it on the new one. The file holds data such as chats, Cowork tasks, files, projects, and memory. The setting is off by default, and the zip file is not encrypted.